`client.beta.memory_stores.memories.create` in the Python SDK adds a memory, a text document addressed by a path, to a Claude Managed Agents memory store (beta). It can be used to seed a store with reference material before any agent runs, which is an optional step. Here `store.id` is the ID of an existing store, followed by the `path` and `content`:

```python
client.beta.memory_stores.memories.create(
    store.id,
    path="/formatting_standards.md",
    content="All reports use GAAP formatting. Dates are ISO-8601...",
)
```